After a run of a skill is graded in Anthropic's skill-creator plugin (anthropics/claude-plugins-official), the results are gathered in one file in the run directory. Six top-level fields cover the graded `expectations`, a pass/fail `summary`, `execution_metrics`, `timing`, verified `claims` and a `user_notes_summary`; a seventh, `eval_feedback`, is optional. The grader agent produces this file, which is found at `<run-dir>/grading.json` and is called `grading.json`.